**Q: I'm writing a parser for Managed Agents sessions and hit the multiagent part. What shapes can that configuration come back in?**

Two. In the beta Sessions API on the Claude platform, `BetaManagedAgentsSessionMultiagent` is the resolved multiagent orchestration configuration as returned on a `session`, and it is one of these objects:

- `BetaManagedAgentsSessionMultiagentCoordinator` is a resolved coordinator topology, with full agent definitions for each roster member. Its `type` is `"coordinator"`.
- `BetaManagedAgentsSessionMultiagent20261001` is a resolved multiagent configuration with three members, as copied to the `session` at creation.

A similarly named type, `BetaManagedAgentsMultiagent`, without "Session" in its name, describes the resolved configuration as returned in API responses, with its own coordinator and `20261001` variants.